**I got `fiscal_year_start_month` = 3 back from Zoho Books. That means the year starts in March, right?**

No, it starts in April. According to the month-end-prep skill's Zoho Books reference in Anthropic's small-business plugin, the `fiscal_year_start_month` value returned by `get_organization` is a zero-based month index, where `0` stands for January. Counting from there, 1 is February, 2 is March and 3 is April. The financial year end is the last day of the month before the indexed month, so a value of 3 gives a year end of 31 March, and a value of `0` gives 31 December. Reading the number as an ordinary calendar month would put the year end one month too early.